No token-count request goes out when a Claude Code mod calls `$.session.usage()` without asking for a breakdown, and that makes the call free. The `context` values it returns are the figures Claude Code's status line already displays under the names `total_input_tokens`, `context_window_size` and `used_percentage`. One mod that relies on this free call, and that makes no model calls of its own, is Token Weather, the context-window forecast published in the anthropics/claude-code-playground repository on GitHub.